**plugin-commands.md (plugin-dev, command-development skill)**

`plugin-commands.md` is an examples file in the command-development skill of the plugin-dev plugin, kept in Anthropic's claude-plugins-official GitHub repository at `plugins/plugin-dev/skills/command-development/examples/plugin-commands.md`. It presents ten example slash commands designed for Claude Code plugins. In order, they are the simple plugin command, script-based analysis, template-based generation, multi-script workflow, configuration-driven deployment, agent integration, skill integration, multi-component workflow, validated input command and environment-aware command.